**Briefing: why the oncall-kit example checks the processor before the deploy**

**What the file is.** `examples/run1-webshop/references-card-declines.md`, in Anthropic's GitHub repository anthropics/oncall-kit, is a triage reference for card declines at an invented web shop. It illustrates the draft that oncall-setup produces in Phase 1, called Mine, from past incidents. Its header says it was drafted from 14 incidents between 2026-04 and 2026-06. The incidents, team names and numbers are sample data and describe no real company.

**The amendment.** According to the fictional record, the reference was amended once. After a failed replay, the processor-status check was moved ahead of deploy correlation, and the step carries the note "added after replay ❌, 2026-06-02". The stated reason is that two past incidents coincided with deploys and were misattributed to them. The responder is therefore told to read the payment processor's status feed before comparing declines with the team's own deploys.

**Causes outside the shop.** Two patterns in the correlation table originate elsewhere:

- When one processor's declines have spiked and its status feed shows degradation, the usual meaning is an upstream outage. The response is to propose failover per the runbook and route to @payments-core. This is the most frequent row in the example, seen five times (INC-311, 318, 322, 340, 347).
- When declines are up for only one card network and issuer-decline codes dominate, the usual meaning is an issuer-side event, "not ours". Support receives comms, and no code action is taken. The example saw this three times (INC-315, 329, 351).

The first pattern names the status feed as its second condition, so the early upstream check supplies the evidence needed to match that row.